**Q: I'm new to accessibility. Does the Design plugin's accessibility-review skill say which problems turn up most often?**

It has a "Common Issues" list. The skill, found in Anthropic's knowledge-work-plugins repository and used for WCAG 2.1 AA audits, names eight:

1. Insufficient color contrast
2. Missing form labels
3. No keyboard access to interactive elements
4. Missing alt text on meaningful images
5. Focus traps in modals
6. Missing ARIA landmarks
7. Auto-playing media without controls
8. Time limits without extension options

The alt text item is specifically about meaningful images, and the last two items are about media that plays with no controls and time limits that a user has no way to extend.